Eval coverage in Claude API cost optimization is counted per traffic class, meaning per distinct workload such as an interactive path or a nightly job. An eval vouches for the class it tests and for no other. Having an eval somewhere in the repository therefore does not unlock tradeoff levers (budgets, effort, model choice, multi-model architectures) everywhere. On any path the eval does not reach, the `/claude-api cost-optimize` workflow marks those levers "needs an eval before applying", exactly as it would in a project with no eval.